The statistical-analysis skill in Anthropic's data plugin (anthropics/knowledge-work-plugins) directs Claude to prefer ranges over single point figures. This is one of its remedies for false precision, the habit of giving a number that implies more certainty than is warranted. The skill supplies sample wording for a churn estimate: "We expect churn between 4-6% based on historical patterns". That phrasing gives a span of values and also states what the estimate rests on.